**Q: The tool dispatch bug in the single-agent-loop-kit support-desk example was there before any folding started, right?**

Right, the plan calls it pre-existing. The audit dated 2026-10-08 in the support-desk example of Anthropic's single-agent-loop-kit repository found that `subagents._run_tools` passed any tool name to the backend, not just the tools that the agent had declared. The plan listed this flaw in subagent tool dispatch among its open questions for owners and named two ways it could end. It would go away as the remaining subagents fold, meaning as their work moves into the main agent, or it could be fixed on its own.